Using a guild channel with the Claude Code Discord plugin requires opting in per channel ID. That ID is a number, copied by turning on Developer Mode in Discord and using right-click → Copy ID; such IDs are called snowflakes. Anyone who needs to set up groups or multiple users, or to learn about DM policies, guild channels, mention detection, delivery config, skill commands or the `access.json` schema, will find those topics in the plugin's ACCESS.md file.